Daniel freelances for several clients and works in many Claude Code sessions each week. He noticed that one session he never labeled suddenly had a descriptive heading after he agreed to a proposal for a checkout redesign. Another session, which he had called "acme-hotfix" himself, kept that name after a similar approval.

Both outcomes come from the same rule in Claude Code's plan mode, the permission mode where Claude proposes changes before it starts the work. When a plan is accepted, the session receives a generated title based on that plan. The exception is a session the user has already named, which gets no generated title.

For Daniel this offers a simple choice. He can leave a session unnamed and let plan acceptance supply a title drawn from the plan, or name it before approving when he wants his own client label to stay.